**Q: In the Slack × Claude Managed Agents quickstart, I believe the code that posts replies is in `src/managed-agents-webhook.ts`, and that `skill.md` is where I'd look for troubleshooting help. Do I have those right?**

You have both right. In `managed-agents/slack` of anthropics/claude-quickstarts, `src/managed-agents-webhook.ts` handles incoming webhooks in three stages. It passes each one through `beta.webhooks.unwrap`, filters by metadata, and then calls Slack's `chat.postMessage` to deliver the reply. The file `skill.md` holds written guidance: the mental model of the bridge, its gotchas, the setup checklist and debugging help. It is also the file that Claude reads when you run `claude "walk me through setting this up"` for the guided setup.